**Q: Which `stop_reason` should my code watch for once Claude calls a tool it found by searching?**

Watch for `stop_reason: "tool_use"`. Suppose a Claude API request to `claude-opus-5-6` includes the tool search tool and a `search_files` tool marked `defer_loading: true`, which keeps it out of context until discovered. Claude searches the catalog, finds `search_files` and calls it, and the response ends with `stop_reason: "tool_use"`. Your application takes over at that point: it runs `search_files` and sends back a `tool_result`. This is the ordinary tool call handling you would use for a tool loaded up front. The search itself runs server-side, while executing the discovered tool remains your application's job.